**Self-test: five questions on scheduling a Managed Agents agent**

These questions cover scheduled deployments, the beta Claude Managed Agents feature that starts agent sessions on a recurring timetable. Answers follow each question.

**1. Which three keys go in the `schedule` object of a create request?**
They are `type`, `expression` and `timezone`, as in:

```json
{"type": "cron", "expression": "0 20 * * 5", "timezone": "America/New_York"}
```

In the C# and Go SDKs the object is `Schedule`, and the cron string and zone are `Expression` and `Timezone`.

**2. Can an agent be scheduled every 20 seconds?**
No. The finest granularity a schedule supports is one minute.

**3. A deployment runs every 10 minutes. How much jitter can apply?**
Jitter is the shift in execution time that the platform adds to spread load, and it goes up to 15 percent of the interval. Fifteen percent of 10 minutes is 90 seconds. That falls between the fixed limits of 5 seconds at least and 9 minutes at most. For a daily schedule, the 9-minute maximum is what applies.

**4. A create call returns `id` `depl_01xyz` with `paused_reason` and `last_run_at` both `null`. Is something broken?**
No. That matches a newly created deployment, whose `status` is `"active"` and whose `schedule` repeats the `type`, `expression` and `timezone` that were sent.

**5. A teammate defines the deployment in a file for `ant apply`. Where does the prompt go?**
It goes beneath the frontmatter. The text there is turned into the `user.message` initial event, the event that begins the work of each session the deployment creates.